**Q: I figured every Claude Code command hook gets ten minutes, but my `UserPromptSubmit` script times out much sooner. Why?**

Ten minutes is the default timeout for `command`, `http` and `mcp_tool` hooks, but Claude Code lowers it on some events:

- 30 seconds for `UserPromptSubmit`, `Interrupt`, `PreModelSwitch` and `PostModelSwitch`
- 10 seconds for `MessageDisplay`

Your script therefore has 30 seconds by default. To override that, set the `timeout` field on the hook, in seconds, for example `"timeout": 120`. `SessionEnd` hooks follow their own rule: they share a 1.5-second budget, which a longer `timeout` in settings can raise up to 60 seconds.